`next_page` appears in Claude Skills API list responses under both shapes, but the surrounding details differ. The current shape, returned without a beta header, is `{ data, next_page }`, takes a `limit` from 1 to 1,000 (default 20), and lists Agent Skill versions newest first. The `skills-2025-10-02` shape is `{ data, has_more, next_page }` and lists versions oldest first. A page cursor from one shape is not valid on the other.